Deciding whether a skill or its MCP server is at fault comes down to taking the skill out of the picture. A prompt to Claude like "Use [Service] MCP to fetch my projects" exercises the MCP alone, and a failure there points to the MCP rather than the skill. Anthropic's guide to building skills for Claude includes this check in its list for MCP connection issues under the label "Test MCP independently."